**Model IDs in Claude SDK examples**

Examples in the Claude SDKs use a current model ID, or the generated constant for one. Bedrock examples use an inference-profile model ID, meaning one with a `global.` prefix or a regional prefix such as `us.`. The rule is one of those that the SDKs share, and it is written in the CLAUDE.md contributor file of Anthropic's anthropic-sdk-rust repository.